Between receiving a tool call from Claude and running the function behind it, an application has one step it should never skip. Tool use on the Claude API lets Claude supply the arguments for functions a developer defines, such as `send_email` or `search_database`. Those arguments need to be examined first, every time, with execution following the check. For `send_email`, that could mean confirming the required parameters were supplied before any message goes out. The practice is called validating tool inputs.